**How many beta headers do I have to juggle for Claude's threshold compaction, and is there one per API?**

Just one is listed as required: `compact-2026-01-12`. It is listed for the Messages API and for no other API. Threshold compaction is the beta feature that automatically replaces older conversation context with a summary when input tokens hit a trigger, and on the Messages API you opt in to it with a `compact_20260112` edit in `context_management.edits`.

Managed Agents has no entry among the feature's required beta headers. Compaction works differently in that product: it is always on, it compacts the session's conversation history to fit the context window, and every compaction emits an `agent.thread_context_compacted` event.